A nightly invoice-summarizing job on a virtual machine has stopped working, and its log shows only a `401` `authentication_error` from the Claude API. The job holds no API key. It authenticates through Workload Identity Federation (WIF), which trades a JWT-SVID (a short-lived JSON Web Token carrying the workload's SPIFFE ID) from Idira Secure Workload Access (SWA) for an Anthropic access token.

The place to look is the **Authentication events** tab in the Claude Console, at https://platform.claude.com/keys/workload-identity?tab=history. It lists the workload's token exchanges, and for a failed one it gives the reason. The developer finds the reason there and applies the fix that belongs to it. Reasons seen with SWA include `jwt_issuer_mismatch`, `jwt_kid_not_in_jwks`, `match_subject_prefix` and `jwt_lifetime_too_long`.